Transcribing audio that has already been recorded is a task covered in the third-party material of the Claude Cookbooks. The transcription is done with Deepgram, which offers speech-to-text among its capabilities. Developers who want to try it can turn to the third_party/Deepgram folder of anthropics/claude-cookbooks, whose README names the resource for this job as the Pre-Recorded Audio Notebook.